**Do I have to choose between a role, XML-tagged documents and quote extraction, or can one Claude prompt use them all?**

They stack. One long-document prompt for current Claude models (Claude 4.6 and later, Claude Haiku 4.5) can open with a role and task, continue with indexed documents, and close with the instruction:

```xml
You are an AI physician's assistant. Your task is to help doctors diagnose possible patient illnesses.

<documents>
  <document index="1">
    <source>patient_symptoms.txt</source>
    <document_content>{{PATIENT_SYMPTOMS}}</document_content>
  </document>
  <document index="2">
    <source>patient_records.txt</source>
    <document_content>{{PATIENT_RECORDS}}</document_content>
  </document>
  <document index="3">
    <source>patient01_appt_history.txt</source>
    <document_content>{{PATIENT01_APPOINTMENT_HISTORY}}</document_content>
  </document>
</documents>

Find quotes from the patient records and appointment history that are relevant to diagnosing the patient's reported symptoms. Place these in <quotes> tags. Then, based on these quotes, list all information that would help the doctor diagnose the patient's symptoms. Place your diagnostic information in <info> tags.
```

The two opening sentences set the role and task, the three `<document>` elements hold the long material, and the ending asks for quotes before diagnostic information.